Blue text in a company data row signals a hardcoded input, such as a raw revenue figure, and black text signals a formula, such as a margin calculated from other cells. Claude is told to apply this color convention by default when building a comparable company spreadsheet, and to drop it if the user's preferences or template ask for other formatting. The convention belongs to the comps-analysis skill, which Anthropic publishes in the anthropics/financial-services repository.